Continuous caption timing in a multi-segment video depends on the order of the steps. Captions added piece by piece would restart at the cuts between segments, so the QuickDesign skill (anthropics/claude-plugins-community repository) lists subtitling each piece individually among the things Claude should not do. Claude first joins the segments, an operation the skill calls the concat, and then captions the joined result. A 3-segment UGC (user-generated content) video that totals 36s is therefore subtitled as one 36s file. The command for that last step is `quickdesign video subtitle`:

```bash
quickdesign video subtitle ./final.mp4 -o ./final-subbed.mp4 --wait
```